**The `GOCSPX-` prefix doesn't reveal the client type**

Two Google client secrets can both start with `GOCSPX-` and still differ in confidentiality. One issued to a **Web application** client is confidential. One issued to a Desktop-app client is not treated that way by Google, so the Enterprise Admin Console accepts it for a managed MCP server in Claude Desktop. When registering a Google OAuth client for such a server, an administrator should pick the **Desktop app** type every time.